A vendor that handles personal data might have a master services agreement (MSA) in place but no data processing agreement (DPA). Flagging gaps of this kind, judged by the relationship type, is part of the gap analysis in vendor-check, a skill in Anthropic's Legal Productivity Plugin. Besides the MSA and DPA, the analysis checks for a non-disclosure agreement (NDA), statements of work (SOWs), a service level agreement (SLA) and an insurance certificate. An absent item is marked "Not found", as in this template line:

```
[CHECK/MISSING] DPA -- [status or "Not found"]
```